Removing the beta header did not rescue an edited history on Claude Fable 5.2. In Claude API observations dated 2026-11-25, a request whose earlier content had changed ahead of a thinking block got a 400 when `prefix_mismatch_behavior` was absent, header or no header, just as it did in `"error"` mode. The one setting that avoided the 400 discarded the affected thinking as a `prefix_binding_mismatch` drop, and that setting was `"drop_block"`.